A developer on a language-learning app adds `cache_control: { type: "ephemeral" }` to her TypeScript `client.messages.create` call, hoping to pay less for the long grammar guide in the `system` prompt. She sends one test request to `claude-opus-5-6`, sees no saving, and suspects a bug.

A single request cannot show a saving. That parameter turns on prompt caching, the Claude API feature for context that repeats across requests, and the first request is paid at full cost. The lower price begins with subsequent requests, so her test needs to send the same context again.

The discount also has a limited scope: it applies only to the cached portion of the prompt. Any part that is not cached gets no reduction. When she projects monthly spend, she should count the first call at full price and apply the saving only to the cached text in later calls.